A `Switched back to` message in Claude Code reports that your cloud provider or LLM gateway refused the test request Claude Code sent for the model you picked. It looks like this:

```text
Switched back to Opus 4.8 because Opus 5.5 is not available to you on Amazon Bedrock
API error: 403 ...
```

The end of the message carries the error to fix. Once you have resolved it, either pick the model again or run `/model` with the ID your provider uses for that model.